**Q: I saw something called Zacks Data while browsing Claude plugins. Is that Anthropic's own financial dataset?**

No, the data comes from Zacks Investment Research. Zacks Data is a plugin listed in the Claude marketplace at claude.com/marketplace/plugins/zacks-data, and its purpose is to let you use Zacks Investment Research's financial data inside an AI chat. The listing's tagline reads "Trusted Financial Data from Zacks Investment Research," and it invites users to use that data "right in your AI chat." The word "trusted" is the listing's own description of the data. The page includes an "Add to Claude" link for adding the plugin.